Multi-agent workflows, real-time conversational voice, proactive trigger APIs and data insight dashboards are features that one education company's engineers were freed to release, its CEO David James Clarke IV said. He credited the agility gained from efficient infrastructure. Anthropic's case study points to lower infrastructure management overhead and to token costs optimized as usage grows, under the pay-as-you-go pricing of Amazon Bedrock, where Praxis AI runs its Claude-powered teaching assistants.